**Who submitted an agent proxy credential that was later enabled?**

Two people take part when a credential reaches a Claude Code agent proxy profile through a one-time provisioning link: a teammate submits it, and an organization owner enables it. The Compliance API (`GET /v1/compliance/activities`) attributes each step on its own event. For the teammate, look back to the earlier `ccr_agent_proxy_provisioning_link_submitted` activity and read its `actor`; both events carry `link_id` and `credential_id`. The owner is the one named as `actor` on `ccr_agent_proxy_provisioning_link_enabled`.